Two fresh runs and one recorded number are enough to compare three conditions in a preserved-thinking eval on the Claude API. The recorded number is the existing score of the current harness, and it carries a condition: if the check that matches each `thinking` block to its conversation (on Claude Haiku 5.5, for example) returned any 400s in those runs, the baseline is not clean. The fresh runs both set `drop_block`, first before the fixes and then after. In the three-arm protocol, the recorded score is Arm 1 and the new runs are Arms 2 and 3.